A QA tester writing assertions for a Zoom integration needs to know what a failed lookup looks like, so her tests can check the right fields. The Zoom plugin's GraphQL reference gives a sample error response from the beta Zoom GraphQL API, which, according to the reference, arrives with HTTP 200 like any other response:

```json
{
  "data": null,
  "errors": [
    {
      "message": "User not found",
      "locations": [{ "line": 2, "column": 3 }],
      "path": ["user"],
      "extensions": {
        "code": "NOT_FOUND"
      }
    }
  ]
}
```

In this sample `data` is `null`. The entry in `errors` holds a readable `message`, `locations` with a line and a column, a `path`, and an `extensions` object containing a `code`. For the missing-user case shown, she can assert on the message "User not found" and on `extensions.code` equal to `NOT_FOUND`.